When writing an Anthropic federation rule for a Google Cloud workload, it helps to know what the Google-signed token states. For Workload Identity Federation (WIF) to the Claude API, the decoded payload names Google as issuer (`https://accounts.google.com`) and `https://api.anthropic.com` as audience. It also gives a service account address such as `inference-worker@my-project.iam.gserviceaccount.com` and that account's numeric unique ID. Those values sit in `iss`, `aud`, `email`, and `sub` respectively, and the payload is rounded out by `azp`, `email_verified`, and `exp`.